**What actually happens when the pull request review crew in claude-quickstarts looks at a PR? Is it one agent doing everything?**

It is several agents, each with one job. The pull request review crew lives in `pr-review-crew/` in the anthropics/claude-quickstarts GitHub repository, and it reviews each pull request that's ready for review. The work passes through five Claude agents:

- A bug hunting agent finds bugs.
- A verifier proves each bug with a failing test, which the crew's own code runs.
- A skeptic scores whether the bug is worth fixing.
- A patcher fixes it.
- A reviewer tries to break the fix.

The crew then leaves one comment on the pull request, and a person decides what merges.